# How to rotate the Inference hooks signing secret with the server in mind

Inference hooks, available only to Claude Enterprise organizations, send signed requests to an organization's AI security server and wait for its allow or deny verdict before Claude processes the checked content. Verifying those signatures is one of the server's jobs, next to reading the request schema and replying in the verdict schema. A secret rotation therefore touches both the claude.ai settings and the server.

1. **Involve the right role.** Configuring Inference hooks takes the `organization:manage` permission, held only by Owners and Primary owners.
2. **Check the circuit breaker.** This breaker stops enforcement after sustained failures attributable to the server. If it is tripped, rotating the secret counts as a settings change and ends automatic recovery. Someone must then turn **Enforce verdicts** back on once the server is fixed.
3. **Prepare the server team.** Rotation is an immediate cutover. No request ever carries signatures from both secrets, so there is no overlap period to depend on.
4. **Click Rotate secret.** The button sits under **Request signing**. An organization with no secret yet sees **Generate secret** there, which creates the first one.
5. **Capture the new value and deploy it.** The new secret is displayed once, and the old one can no longer be retrieved.
6. **Expect stragglers.** Requests signed with the previous secret can still arrive briefly after rotation, and the server's verification logic has to handle that switchover.

To pause checks while working on the server, turn **Enforce verdicts** off. Within about a minute nothing more is sent, requests already in flight complete under the old setting, and the signing secret is kept. Enforcement turned off by hand stays off until someone turns it back on.